A monthly moderation budget of $180,500 USD appears twice in Anthropic's estimates for a social media platform with 1 billion posts of 100 characters. Of that sum, $143,000 pays for 28,600 MTok (million tokens) of input at $5.00/MTok, and $37,500 pays for 1,500 MTok of output at $25.00/MTok. The two models that each arrive at this amount are Claude Opus 5 and Claude Opus 4.8, so switching between them leaves the estimate unchanged. What a platform really spends might differ from the projection.